"We never touch old messages," says the developer of a hiking-gear advisor whose longer chats hit 400 errors. On Claude models with preserved thinking, such as Claude Sonnet 5.5, each response's `content` array has to return to the Claude API whole and in order, and ordinary plumbing often alters it. Three places are worth checking:

- **The serializer.** It may drop block types it doesn't know, or reorder, merge, or split blocks, which changes what came before every later block.
- **A filter for empty-looking thinking blocks.** Such a block is complete, because its `signature` holds the encrypted reasoning. Skipping all of them loses that reasoning; skipping some leaves a gap that invalidates later thinking.
- **A custom stream parser.** It may drop a thinking block that received no text. The SDK's stream helpers keep that block.